For a year, a marketing analytics agent used a hand-issued secret to reach a campaign tool. The team has moved to per-agent tokens, and the developer plans to archive the old entry and call the cleanup done.

The new setup is a `wag` credential, part of workload authorization grants (beta) in self-hosted Claude Managed Agents, where the server gets an OAuth access token for each agent. When a `wag` credential replaces another vault credential, retiring the earlier one has two parts. Once nothing uses the earlier secret, revoke it at the place where it was issued. Also delete its credential from the vault.

Deleting is the right action because archiving can leave a secret stored. The developer confirms that nothing still uses the old secret, has its issuer revoke it, and deletes the old credential.